**Q: I've set up plenty of AWS integrations, so I'm guessing the Eon plugin for Claude gets its IAM role through a CloudFormation stack. Right?**

Yes. The `aws-onboarding` skill in the Eon plugin, listed in the Claude marketplace, guides users through connecting their AWS source accounts to the Eon platform, and the IAM role is provisioned by deploying the Eon CloudFormation stack. According to the listing, the skill's coverage includes viewing existing connections, deploying that stack, and registering the role. GCP accounts are handled separately in the same plugin, by a skill named `gcp-onboarding`.